OpenTelemetry support in the Anthropic Ruby SDK depends on a step taken by the application: registering an OpenTelemetry tracer provider. After that registration, the SDK emits a span, the unit of trace data in OpenTelemetry, for each request it sends to the Claude API. The spans can be sent on to the application's observability platform.